**Reference card: events in the async tools tutorial client**

Scope: the Python tutorial client for async tools in Claude Managed Agents (beta, header `managed-agents-2026-04-01`). The client runs a custom tool called `deploy` in the background while it continues to read the session's event stream.

| Event | Direction | What the client does |
|---|---|---|
| `agent.custom_tool_use` | Received | Starts `deploy` on a background thread as soon as the event arrives |
| `user.custom_tool_result` | Sent | Reports the outcome, and only after the tool has succeeded or failed |
| `agent.message` | Received | Prints each text block |
| `session.status_idle` | Received | Checks the stop reason |
| `session.status_terminated` | Received | Leaves the loop |

**The idle check.** A stop reason says why the session went idle. The loop treats one value differently from all the others:

```python
case "session.status_idle":
    # At requires_action, a call waits on you, so keep reading
    if event.stop_reason.type != "requires_action":
        print(f"Session idle: {event.stop_reason.type}")
        break
```

At `requires_action`, a call is waiting on the client, so the turn is unfinished and the loop continues without printing an idle line. Any other value is printed and ends the loop. A last line of `Session idle: end_turn` shows that the turn is over, but `end_turn` is not the only value that can appear there, so read the name after the colon.

**Assumptions behind this handling.** The client was written for a narrow case with three conditions:

- The agent calls `deploy` one time.
- There is no budget.
- No other call waits on the client.

**Permission limit.** The client does not inspect each call's permission outcome. It is suitable only for tools on `always_allow`, which is the default for a custom tool created through the API.